**Q: We've configured so many MCP tools in our third-party Claude Desktop deployment that their definitions seem to eat the context window. Is removing servers the only fix?**

There's another option. Claude Desktop v1.21459.0 (2026-07-14) added the `toolSearchEnabled` key for third-party (3P) deployments. When it is enabled, Code and Cowork sessions load MCP tool schemas (the definitions of each tool) on demand instead of placing every schema in context up front. That helps when many configured tools would otherwise crowd the context window. Check one prerequisite first: the feature requires an inference endpoint that forwards `anthropic-beta` request headers, so confirm that your endpoint passes those headers along before you enable the key.